**Briefing: What AWS Startup Advisor Offers a Team With a Running System**

*What it is.* The Claude marketplace on claude.com carries a plugin called AWS Startup Advisor, at `https://claude.com/marketplace/plugins/aws-startup-advisor-aws`. According to that listing, the plugin places an AWS Startups Solutions Architect in the user's coding assistant. This briefing covers the three listed capabilities that concern software already in operation.

*Migration from another platform.* The listing says the plugin can migrate a user from four named platforms: Azure, Google Cloud, Heroku or Render. A team hosted on any one of those four falls within the wording of the claim.

*Moving model calls.* A model call is a request that an application sends to an AI model. By the listing's account, AWS Startup Advisor can move those calls to Amazon Bedrock. This appears as its own item, separate from platform migration. For migration, the listing names the places a user is leaving, while for model calls it names the destination, Amazon Bedrock.

*Incident investigation.* A production incident is a problem in the live system that real users depend on. The listing states that the plugin can investigate such incidents. The verb it uses is "investigate," and the claim should be read at that scope.

*Attribution.* Each of the three capabilities above (migrating from Azure, Google Cloud, Heroku or Render, shifting model calls to Amazon Bedrock, and looking into production incidents) is the marketplace listing's own description of what the plugin can do.